**Q: I thought Claude Code's output was limited to terminal text. During an incident I'd love something visual to share. Do I need to build that page myself?**

You don't, because Claude Code has Artifacts. An Artifact publishes session output as a private, interactive web page. It is intended for output you want to see or share visually rather than as terminal text. For your case, an Artifact could be an incident timeline that updates as Claude investigates, so you can follow the investigation on the page.